The `inspection-to-capa` skill in Claude for Manufacturing tells Claude to print every document it produces in the reply, in full, because a document that exists only on disk "has been neither seen nor checked." An extra saved copy is allowed as Word or Excel, never `.txt`, but a file in place of the reply is not. Two further rules apply: a record passed to another skill is saved and summarised, not pasted as raw YAML, and the name on an approval is asked for, not taken from the account.